**Q: Where do I find the block ID for a Connector Request Block? I assumed I'd store it and look the block up later through Claude's Connectors API.**

There is no block ID to store. A Connector Request Block, the object that stops your organization's members from asking for one directory connector, has no identifier of its own. You address it by `directory_connector.id`, the ID of the blocked connector's listing in the connector directory, which is prefixed `mcpd_`. Save that value and use it in the path:

```
GET /v1/organizations/connector_request_blocks/{directory_connector_id}
```

Include the header `anthropic-beta: ce-connectors-2026-09-16`. The Connectors API is a beta for Claude Enterprise organizations only. It excludes Claude Platform (Claude Console) organizations and organizations with HIPAA readiness enabled.